To remove someone from an RBAC Group through the Claude API, a request has to say which group and which person. Remove RBAC Group Member takes both answers as strings in the URL path: the group's ID goes in `rbac_group_id`, right after `rbac_groups/`, and the User's ID goes in `user_id`, right after `members/`.

```
DELETE /v1/organizations/rbac_groups/{rbac_group_id}/members/{user_id}
```

The call is part of the RBAC Groups API for Claude Enterprise organizations only, and it does not work on identity-provider groups, whose source type is `"scim"`.